Arcjet is a plugin listed in the Claude marketplace at claude.com/marketplace/plugins/arcjet. Its listing describes Arcjet as "the runtime security platform that ships in your AI code." The product is presented there as a set of real-time security building blocks, which a developer calls from inside the application. According to the listing, those calls come before an action happens.